Less than 1% of findings were marked incorrect by Anthropic's engineers over months of internal use of a multi-agent reviewer, the company reported in March 2026. How often findings appeared depended on size. Pull requests under 50 lines got them 31% of the time, with an average of 0.5 issues, against 84% and an average of 7.5 issues for those changing over 1,000 lines. These figures come from Anthropic's own use of Code Review in Claude Code.